Is a developer charged again for thinking that Claude produced three turns ago? The output charge does not repeat, since thinking tokens are billed as output only at generation. On a model where the Claude API keeps previous thinking blocks, such as Claude Haiku 5.5 or Claude Mythos 5.2 by default, that older thinking travels along in later requests as conversation history. There it is billed under the other category, as input tokens.